**How do I make Claude Code's background processes go through our corporate launcher?**

*Our company starts tools through a wrapper executable. Claude Code also starts copies of itself for background work. Can those go through the wrapper as well?*

Use `CLAUDE_CODE_PROCESS_WRAPPER`, which Claude Code 2.1.208 added on July 14, 2026. With it, agent view and the background service honor a corporate launcher. They do so by running every Claude Code self-spawn, meaning each time Claude Code starts another Claude Code process, through the required wrapper executable. That covers the case you are asking about, where the process is started by Claude Code and not by a person. Confirm with `claude --version` that your machines run 2.1.208 or later.